**Briefing: chat in the Zoom plugin's Video SDK guidance for Linux**

The anthropics/knowledge-work-plugins repository on GitHub includes a partner-built Zoom plugin for Claude. Its README describes it as "A Claude plugin for planning, building, and debugging Zoom integrations." The plugin helps choose the right Zoom surface, shape implementations, debug failures, and route into the right Zoom references without making the user read the whole documentation tree first.

One of those references is a short example titled "Chat (Linux)". It belongs to the plugin's Video SDK skill and is stored at this path:

```
partner-built/zoom-plugin/skills/video-sdk/linux/examples/chat.md
```

The example names three needs for which chat is the recommended tool:

1. Bot commands are the first listed use.
2. Status updates are the second.
3. The third is a control channel for media pipelines.

A single sentence sets the condition for adopting the pattern: "Use this pattern when chat acts as a lightweight control or status channel around your media workflow." The media workflow is the main work in this arrangement, and chat sits around it. Chat carries instructions when it serves as a control channel, and it carries reports when it serves as a status channel. In both roles the example describes the channel as lightweight.